**Translation notes: rewriting a Java invoice extractor in Ruby and PHP**

An invoice extractor written with Anthropic's Java SDK calls Claude on Amazon Bedrock's `bedrock-runtime` endpoint. Two teams are rebuilding it, one in Ruby and one in PHP. These notes separate what changes with the language from what is fixed by the endpoint.

**What changes: client construction.** The Java original authenticates with a bearer token, used instead of AWS credentials, and builds a backend object. Its `Region` type is `software.amazon.awssdk.regions.Region`:

```java
AnthropicClient client = AnthropicOkHttpClient.builder()
    .backend(BedrockBackend.builder()
        .apiKey("your-bearer-token")
        .region(Region.US_WEST_2)
        .build())
    .build();
```

Ruby uses a dedicated client class with keyword arguments, and the region becomes a string:

```ruby
client = Anthropic::BedrockClient.new(
  api_key: "your-bearer-token",
  aws_region: "us-west-2"
)
```

PHP uses a static constructor from the `Anthropic\Bedrock` namespace, token first and region second:

```php
use Anthropic\Bedrock;

$client = Bedrock\Client::withApiKey('your-bearer-token', 'us-west-2');
```

In all three languages the bearer token sits in the API key slot and travels with a region.

**What stays: endpoint support.** The extractor depends on structured outputs for its invoice fields. A planned dispute-review mode would use thinking, and an audit view would use citations. `bedrock-runtime` supports all three features.

Input handling carries a limit that no rewrite removes. The PHP team proposed passing links to scanned invoices, and the Ruby team proposed uploading them once through the Files API. Neither works, because this endpoint accepts no URL sources for images or documents and doesn't support the Files API.

If the extractor targets a model numbered 4.6 or lower, pin each SDK to its last major version before API version `2026-10-21`, since such models can return a 400 error for that version on Bedrock.